The operations director of a design agency suspects that the company's spending on Claude climbed partway through the year, and he asks a developer to show how the dollar amount moved across those months. The developer finds Get Cost Over Time in the beta organization Analytics API on the Claude platform:

```
GET /v1/organizations/analytics/cost_report
```

What comes back is cost in USD over time across a date range, which lets the director see the movement he asked about. The developer also tells him that this endpoint is marked Legacy. Its path is easy to mix up with `/v1/organizations/analytics/cost`, a different endpoint called Get Cost By Dimension, which breaks USD cost out by dimension and has no Legacy label.